Under `output_dtype="binary"` or `output_dtype="ubinary"`, a supported Voyage AI model quantizes every embedding value to one bit and packs the bits, eight at a time, into 8-bit integers. The returned list therefore has 1/8 as many entries as the embedding has dimensions. The two options differ in how a packed byte is written. `ubinary` converts it directly to a `uint8`. `binary` produces an `int8` by the offset binary method, so an unsigned 77 becomes 77 - 128 = -51.